# Postmortem: Data Retention Errors After an Enterprise Frontier Safeguards Approval

**Background.** An engineering firm on Claude Platform on AWS was approved through the application for Enterprise Frontier Safeguards (EFS), which is in beta. It wanted only the data retention exemption. With that exemption, an organization that already has Legacy zero data retention (Legacy ZDR) can use supported Covered Models, the models that require data retention, under Legacy ZDR. The firm's organization served employees only and had HIPAA readiness off.

**First failure.** An engineer called a supported Covered Model from a Legacy ZDR workspace and received a data retention error. Nobody had arranged for the organization's use to be set. The team had expected a prompt like the one on Claude Platform, where a company marks organizations **Internal use** during setup in the Verification Portal. No such question appears on Claude Platform on AWS or on Claude Models on Google Cloud (Anthropic managed). There, the account team or support sets the use on request. The firm asked its account team for internal use.

**Second failure.** After the change, another engineer saw the same error and reported that the exemption was still missing. That request had gone to a model that the exemption doesn't support, which fails identically. The error alone couldn't tell the two causes apart.

**Resolution.** The team repeated the check with all three conditions met:

1. The model was a supported Covered Model.
2. The workspace used Legacy ZDR.
3. The workspace belonged to an internal use organization.

The request succeeded, which confirmed the exemption. Had the exemption been absent, that request would have returned a data retention error.